**Anthropic limited our organization to billing customers. Can we keep our self-link as a post-launch smoke test?**

*We linked the organization that owns the app during development, and I'd like to keep sending checks through it.*

That plan breaks at publish time. When Anthropic has limited your organization to billing customers, a Linked billing (beta) link to the app's owning organization works only while the app's status in the Claude Console is **Testing**, which is the status of an app you haven't published. After you publish the app, requests billed through that link get `linked_billing_required`.

The cutoff is publishing, so it arrives as soon as the app leaves **Testing**. Finish any checks that depend on the self-link before you publish.